**Q: Where's the admin toggle to hide "Always allow FactSet tools" in the Claude Office add-in?**

There isn't one. Nothing in the Enterprise Admin Console removes the "Always allow" button from a connector's approval card in the Claude for Microsoft 365 add-in. The add-in asks a member before each tool call until the member selects that button, and the choice then covers all of that MCP server's tools. To keep a server's tools from members, withhold the server itself. Removing it in the console withholds it from everyone. Setting a server list without it in a group's permission policy withholds it from that group, although a member can keep it through another group whose policy selects it. Both methods affect Claude Desktop as well as the add-in.